In a Kubernetes deployment of self-hosted Claude Managed Agents, you supply the PostgreSQL database yourself, since it stays outside both Helm charts in the release archive. The schema inside that database is applied for you by the same chart that starts two server instances and puts a Service in front of them. That chart is `cma-server`, and the namespace where the servers run is also called `cma-server`.